**Q: I heard Anthropic published a guide on making slow code faster with Claude. What is it, and when did it come out?**

That is "Optimize code performance quickly," an article on claude.com dated October 6, 2025 and filed under the product Claude Code. Its theme is a shift from reactive profiling, where developers investigate slowness after it appears, to proactive optimization, where they find and fix bottlenecks in a codebase before those bottlenecks slow down production. The article covers two ways of doing this with Claude. One is Claude.ai, the web interface where you paste slow functions for analysis. The other is Claude Code, the agentic terminal coding tool that works across a whole project.